**Q: My trick for keeping an old chat in Claude Desktop from expiring has been to rename it or pin it now and then. Does that still reset the retention clock?**

Not since Claude Desktop v6.28899.2 (2026-11-19), if you're on a third-party deployment. That release changed what counts as activity for `chatSessionRetentionDays`, `coworkSessionRetentionDays` and Free up space. Renaming an idle chat or Cowork task, pinning it, or moving it to a project no longer counted.

Turning a connector or tool on or off stopped working as well: it no longer bought the chat or task one more period each time. Sending a message did count as activity.